Claude Managed Agents has two cases in which Anthropic's published rates are not the place to find a price. On Amazon Bedrock, AWS bills the usage, and the Managed Agents rates on Anthropic's pricing page don't apply. For self-hosted Claude Managed Agents, the price comes from your Anthropic account team, which is the contact for that deployment option.